**`--resume` for multi-step Claude Code automation**

The `--resume` flag picks up an earlier Claude Code session with its full context. In headless mode (the non-interactive `-p` mode), the JSON output includes a `session_id`. Capture that value and pass it to `--resume` later:

```bash
claude --resume "$(jq -r .session_id /tmp/plan.json)"
```

Here `jq` reads the ID from saved JSON output in `/tmp/plan.json`. One script can start the work and a different script can continue it, which helps when the first pass writes a plan and the second executes it.